**Q: Browsing the beta types for Claude's Messages API, I keep seeing names ending in `Config` next to the browser tools. What are those, and is there one shared object or one for each tool?**

They are per-tool objects, and each holds the config overrides for a single tool in the `browser` toolset. The naming follows the tool:

- `BetaBrowserMiddleClickConfig` for `middle_click`
- `BetaBrowserMouseMoveConfig` for `mouse_move`
- `BetaBrowserNavigateConfig` for `navigate`
- `BetaBrowserNewTabConfig` for `new_tab`
- `BetaBrowserReadConsoleConfig` for `read_console`

A config type is distinct from the other two types each of these tools has. For `navigate`, for instance, `BetaBrowserNavigateInput` is the input of a call, `BetaBrowserNavigateToolUseBlock` is the tool use block that carries that input, and `BetaBrowserNavigateConfig` holds the tool's config overrides.